A developer's terminal tool for log analysis loops over each Claude API response and prints only the blocks of type `text`. During a long investigation with Claude Fable 5.2, the terminal stays blank across many tool calls, and he concludes that the model has nothing to report.

The updates may exist in a block type he skips. On Claude Fable 5.2, the notes the model writes between tool calls are returned as progress-update `thinking` blocks. They say what the model found and what it's doing next. At the default `thinking.display` value, `"omitted"`, those blocks carry empty text.

Two things therefore hide the progress: his filter drops `thinking` blocks, and the default setting leaves them empty anyway. He needs to set `display` to `"summarized"` or to `"updates"` (beta, `thinking-display-updates-2026-08-18` header), and print the non-empty `thinking` blocks too.